`anthropic.Anthropic()` creates the Claude API client in Anthropic's Python ticket routing example, and `DEFAULT_MODEL` holds the model ID for Claude Haiku 5.5. The client then sends the classification prompt, a string that contains the ticket text, as a single user message:

```python
client = anthropic.Anthropic()
DEFAULT_MODEL = "claude-haiku-5-5"

message = client.messages.create(
    model=DEFAULT_MODEL,
    max_tokens=2048,
    output_config={"effort": "low"},
    messages=[{"role": "user", "content": classification_prompt}],
    stream=False,
)
```

The request allows up to 2048 tokens through `max_tokens`, runs at low effort and is not streamed.